Claude Cowork combines local files and live web data in one workflow. Within a single conversation, Claude reads documents from a user's folders, pulls current figures from websites, and merges both into one deliverable. A finance team might point it at a folder of board decks for quarterly revenue and at FRED, an online source of economic data, for GDP growth and inflation. Claude then builds a chart comparing the company's growth with those economic indicators.